**The Vani plugin for Claude only does flowcharts, right?**

No, flowcharts are one of several content types. The Vani by Zoho plugin, as listed in the Claude marketplace, includes createFlowchart, but it sits beside other tools for visual and structured content:

- createMindmap
- createKanban
- createTable
- createStack
- createConnection

Two further tools round out this group: applyTextStyle and batchUpdateData. The listing's own description is similarly broad, mentioning diagrams, shapes, text, connectors and Kanban boards among the things a user can build in a Vani Space (a Vani workspace) by describing them to Claude. The listing gives these tools by name only and does not document their parameters.